**Q: Why does the state Medicaid crawl in Anthropic's fraud-detection skill bother with a browser? I'd have expected a plain command-line fetch to do the job.**

The reason given in `state-policy/CRAWL.md` (fraud-detection skill, healthcare plugin, anthropics/healthcare) is that "curl often 403s on state sites". In other words, the command-line tool curl frequently gets an HTTP 403 error back instead of the page. The instructions therefore have Claude open each state's Medicaid policy index in Chrome and read it there with two tools:

```
mcp__claude-in-chrome__navigate
get_page_text
```

The first opens the index URL and the second returns the page's text. From that text Claude identifies the policy and billing-guideline documents whose PDF links go into the state's `<state>.json` config.